**How to have a Claude Managed Agents agent revise a Markdown manual and return the new draft (Python)**

The agent in Claude Managed Agents (beta, header `managed-agents-2026-04-01`) can work with documents such as `.md` and `.txt` files as well as source code such as `.py`, `.js`, `.ts`, `.go` and `.rs`. These steps use the Files API, which Amazon Bedrock sessions do not use to get files. They assume an SDK `client` plus existing `agent` and `environment` objects.

1. Upload the manual and mount it in the session's sandbox.

```python
from pathlib import Path

manual = client.files.upload(file=Path("manual.md"))
session = client.beta.sessions.create(
    agent=agent.id,
    environment_id=environment.id,
    resources=[
        {"type": "file", "file_id": manual.id, "mount_path": "/manual.md"},
    ],
)
```

2. Ask for a new file. The mount at `/mnt/session/uploads/manual.md` is a read-only copy, so the agent cannot edit it in place and your upload stays as it was. Tell the agent to save its revision as `/mnt/session/outputs/manual-revised.md`.

3. Retrieve the draft. Whatever the agent writes to `/mnt/session/outputs/` becomes available through the Files API, scoped to this session.

```python
files = client.beta.files.list(
    scope_id=session.id,
    betas=["managed-agents-2026-04-01"],
)
for f in files:
    if f.filename == "manual-revised.md":
        client.files.download(f.id).write_to_file("manual-revised.md")
```

Filtering by `scope_id` requires the beta header that the list call passes.

4. Retry if nothing matched. An output can show up a few seconds after the session goes idle, so wait briefly and list again. Once the file is in the list, its upload is complete.